**Q: I already use E2B sandboxes for other things. Can I run the Claude Agent SDK research agent from the Claude Cookbook's hosting notebook there, and how do I find its address?**

Yes. Build an E2B template named `research-agent` from the notebook's `hosting/Dockerfile`, then start it from Python:

```python
from e2b import Sandbox
sbx = Sandbox(template="research-agent") # template built from hosting/Dockerfile
sbx.commands.run("./hosting/entrypoint.sh serve", background=True)
url = sbx.get_host(8000)
```

The `commands.run` call launches the entrypoint script with `serve` and passes `background=True`. The agent's server is exposed on port 8000, and `sbx.get_host(8000)` returns the URL. Mount something at `/data` so that sessions persist.